`overloaded_error` is an `error.type` value that a Claude API stream can deliver in an error event, meaning an error sent after streaming has started. With the latest Anthropic Python SDK, a `try` block encloses both the `with` statement and the text loop. The `anthropic.APIStatusError` branch handles that one type and re-raises every other error.

```python
client = anthropic.Anthropic()

try:
    with client.messages.stream(
        model="claude-opus-5-6",
        max_tokens=1024,
        messages=[{"role": "user", "content": "Write a haiku about rain"}],
    ) as stream:
        for text in stream.text_stream:
            print(text, end="", flush=True)
except anthropic.APIStatusError as e:
    if e.type == "overloaded_error":
        print("\nOverloaded:", e.api_message)
    else:
        raise
```